A platform engineer hosts Claude Code sessions on her company's own machines with the self-hosted runner. The repository is large, and the mobile team wants Claude to begin inside their subfolder, but they don't want settings and hooks to load any differently.

Claude Code 2.1.330 added an option for this to the self-hosted runner, available as a flag or an environment variable:

```text
--start-dir
SELF_HOSTED_RUNNER_START_DIR
```

Either form has Claude start its work in a folder of a repository. Settings and hooks load as they would without the option, so pointing it at the mobile team's folder moves the starting place and leaves the configuration loading unchanged.